**Q: Hey, we like the answers our Claude support agent gives, but customers wait a bit long for them. Can we speed it up and keep the model we have?**

Yes, and that's the first thing to try. Lower the effort level, which is the initial lever for getting faster replies from a Claude customer support agent. If you started on Claude Opus 5.6, the suggested first choice for support, you can stay on it while you test a reduced effort level.

Changing models is the second step. It applies when retrieval-augmented generation (RAG), tool use or long prompts still leave replies too slow. In that case, try Claude Haiku 5.5, which is fastest at `low` effort.